**Our admin controls plugins and hasn't turned on the Engineering one. I guess that means I can't draft postmortems in Claude Cowork until they do?**

You don't need to wait. The Engineering plugin is optional for this job. If your admin manages plugins and it isn't available yet, skip that step, because a plain postmortem prompt works without it.

What the plugin adds is a head start: its `/incident-response` skill is already structured to walk an incident channel and reconstruct a timeline. Without it, you spell out the request yourself. Name the incident channel, then ask Claude to reconstruct the events with timestamps, write the customer impact summary, identify the root cause and contributing factors, and draft a blameless postmortem in your template with owners on every action item.